An application built around a Model Context Protocol (MCP) server has three parts that the server can serve: the model, the app itself and the people using it. Asking which part benefits points to a primitive. Something meant for the model is a tool. Data intended for the app is delivered as a resource, while a workflow meant for users is a prompt.